The cancellation deadline for a Claude Pro or Max subscription is 24 hours ahead of the next billing date. Cancelling at least that early avoids charges for the next billing period. The cancellation itself is made under Settings > Billing, in the Cancellation section, and the paid plan stays usable until the current billing period ends.